Switching a workload to Claude Haiku 5.5 means taking `fallbacks` out of the request and doing any retry in client code. That model has no fallback models, and listing them returns a 400: ``'{model}' does not support the `fallbacks` parameter.`` Ten models do support having the Claude API retry a refusal elsewhere: `claude-fable-5-2`, `claude-fable-5-1`, `claude-fable-5`, `claude-mythos-5-2`, `claude-mythos-5-1`, `claude-opus-5-6`, `claude-opus-5-5`, `claude-opus-5`, `claude-sonnet-5-6` and `claude-sonnet-5-5`. The capability they share is server-side fallback, which is in beta under the header `server-side-fallback-2026-07-01`.